Chemistry students upload instrument readings to a lab notebook app, where Claude runs code to fit curves and save plots. On long jobs the turn stops early, and the developer wants the plots made so far to be there when the work carries on.

This is a `pause_turn` response from the Claude Messages API: the server-side loop that runs server tools reached its iteration limit, 10 per request by default. With the code execution tool, the response can include a `container` field, and the turn's files depend on it. When a paused response includes a `container`, the continuation request should send that container's ID back so that the turn keeps its files.

The ID is an addition to the usual steps: the response's `content` unchanged as an `assistant` message, the same `tools`, and no user message afterward. Requests that enable Resumable Messages (beta) continue with the resumption token.